Users of a grant-writing assistant complain that the screen stays blank for a while and then a whole block of text lands at once. The developer is already reading a live stream, so he suspects a bug in his network layer.

The behavior is expected in Claude Managed Agents (beta). On the session event stream, the agent's response text arrives as buffered `agent.message` events. Each one is emitted only after the model request that produced it completes, so text shows up in finished pieces even though the stream itself is real-time.

To render words while the model is still generating them, he needs to preview responses with event deltas, which use the `event_start` and `event_delta` types. If showing completed messages is acceptable, handling `agent.message` alone is enough for the text.